A game programmer keeps several working copies of one repository checked out side by side, one for each feature. Git calls these extra checkouts worktrees. While cleaning up after a release, he clears the project's stored conversations and sees that some were left behind.

The command he used is `claude purge`, the Claude Code command that clears local data. It can report either `Transcripts stay for sessions in <path>` or `Transcripts may stay for any git worktrees`. Both messages call for the same two steps, in this order. First, he checks that each worktree belongs to this project. Then he runs the command on that worktree's own path:

```
claude purge <path>
```

He repeats the check and the command for each worktree in turn, and he skips any worktree that turns out to belong to some other project.